A thinking summary is the text that the Claude API places in a thinking block's `thinking` field when `display` is `"summarized"`. Its timing depends on the model: some models stream it while Claude thinks, and others deliver it after the reasoning ends. Its level of detail can also be uneven. On Claude Opus 4.6, Claude Sonnet 4.6, Claude Opus 4.5, and Claude Haiku 4.5, the first few lines are more detailed than the remainder.